Consider a Claude Enterprise admin who declines a request for more usage in the morning and reconsiders in the afternoon. The declined request stays `denied`, yet nothing prevents the admin from lifting that member's spend limit directly, whenever they choose. The member, for their part, could have sent a fresh request right after the denial. What would hold back a new request is an undecided one: the Spend Limits API's `pending` status, limited to one per member at a time.